**How can a script check which Anthropic organization it's talking to?**

*We have a few organizations, and before my automation changes anything I'd like it to print the details of the org its credential belongs to. Is there an endpoint for that?*

Yes. Claude's Admin API, the part of the platform that manages an organization and sends no messages, returns organization info at `GET /v1/organizations/me`. The Python SDK exposes it directly on the organization accessor (SDK releases from August 26, 2026 on):

```python
org = client.beta.organization.retrieve()
print(org)
```

From a shell, the `ant` CLI does the same thing:

```bash
ant beta:organization retrieve
```

Notice the space before `retrieve`. Sub-resources such as members use a colon (`ant beta:organization:users list`), while organization info is a command on `beta:organization` itself.